Ingrid maintains a service that Claude calls from Slack. She added a filter that rejects any credential it has seen before, and now ordinary requests fail. Her logs show the same token identifier repeating, mixed with new ones.

Her service is a gateway in Claude Tag's Federated agent access, and the repetition is expected. Claude reuses an identity token for a session's requests to the same gateway for about five minutes, half the token's 10-minute lifetime, or until the gateway answers 401 to it (current behavior, may change). A busy session can use many tokens at the same time, so a gateway sees both repeated and new `jti` values.

Ingrid should drop the single-use filter, since a repeated `jti` is normal. She also shouldn't assume one token per session. Answering 401 to a token ends Claude's reuse of it.